A maintenance planner wants Claude to see equipment records and repair history, but his maintenance software, Limble CMMS, is not one of the four supported connectors in Anthropic's Claude for Manufacturing plugin. The plugin's `custom-connector` skill uses exactly this case as its worked example of Tier 1 on the access ladder, where the vendor already publishes an MCP server. Limble hosts one at `mcp.limblecmms.com`, authenticated with an API client ID and secret, so nothing needs building. A Limble admin generates the credentials in Limble's admin settings, and they are entered in connector settings, not in the conversation. Once connected, the server gives assets, maintenance work orders, maintenance history and PM schedules. The connection should be planned as read-only, because write scope for closing out or updating work orders isn't confirmed in Limble's public setup guide.